Three conditions have to hold before the Amazon S3 service may put an inventory report into a customer-held bucket created from Anthropic's Enterprise Frontier Safeguards (EFS) CloudFormation template. `aws:SourceAccount` must be the AWS account that owns the bucket, `aws:SourceArn` must be that same bucket, and `s3:x-amz-acl` must be `bucket-owner-full-control`. When they do, `s3.amazonaws.com` is allowed `s3:PutObject` in two places, `inventory/*` and `safeguards-data/inventory/*`. The bucket policy grants this through the statement named `S3DeliversInventoryReports`.